During busy hours, a docket data service sometimes gets more requests than it can handle. Its site reliability lead has to choose between letting extra requests hang until they expire and rejecting them with a message.

If the service is offered as a connector for the Claude for Legal plugins, Anthropic's guide favors the message. CONNECTORS.md in the anthropics/claude-for-legal repository asks for rate limits and errors that degrade gracefully. A connector here is an MCP server that exposes an outside system to Claude as tools. The guide notes that the plugins have a fallback for when a connector isn't responding, and it states the preference directly: "a clean error is better than a timeout."

The reliability lead would configure the server so that a rate-limited or failed request returns a clear error instead of stalling until it times out.